A retail analytics vendor sells a reporting agent that answers questions while long warehouse queries run in the background. It was built on the Claude API, and two new customers want it deployed through Google Cloud and Microsoft Foundry. The developer dreads maintaining a separate model list for each.

The agent uses async tools on the Messages API, where a slow call first gets a `status: "running"` result and its outcome arrives later. Claude Models on Google Cloud, both Anthropic managed and Google managed, and Microsoft Foundry (hosted on Anthropic) support the same 14 models as the Claude API: Claude Fable 5.2, 5.1 and 5; Claude Mythos 5.2, 5.1 and 5; Claude Opus 5.6, 5.5, 5 and 4.8; Claude Sonnet 5.6, 5.5 and 5; and Claude Haiku 5.5. One list covers these platforms. Microsoft Foundry (hosted on Azure) is a different offering with fewer supported models.